An engineering director notices that her best people spend their weeks keeping agents running and scaling, and she wonders what they would work on if that job were handed off.

Rakuten faced the same choice after building its own agent infrastructure. Yusuke Kaji, Rakuten's General Manager of AI for Business, said that with Claude Managed Agents handling scalability and reliability, managing the agent execution layer was no longer the company's core objective. The same engineers, he said, could be redirected toward the two things that differentiate Rakuten. One is the agentic experience itself. The other is the safe, governed integration of agents with corporate systems. Kaji tied the decision to speed: "We see value in accomplishing things in a week rather than a year."